Marcus had seen sessions start without a repository they couldn't access, so he assumed any clone problem would be shrugged off. Then the link to the git server dropped briefly and a session failed outright.

He operates runners, the processes that execute cloud sessions for Claude Code self-hosted environments, in public beta on Team and Enterprise plans. Since v2.1.274, a runner with no `checkout` hook can skip a read-only repository on specific refusals: not found, no credentials, failed authentication, or `access denied by the git proxy`. The session start still fails in these cases:

- a network failure
- a timeout
- any other HTTP `403`
- a refusal for a repository the session pushes results to
- a skip that would leave the session with no repository at all

The dropped link was a network failure, so the failed start was expected behavior.